Priya handles finance operations at a design agency. Team members keep asking for their Claude spending caps to be raised, and she wants a small internal tool to see those asks and answer them. She needs to know which calls the tool can make.

The Claude API covers this with the spend limit Increase Requests resource, documented in the organization part of the API reference. It has four endpoints, all under `/v1/organizations/spend_limit_increase_requests`: list, get, approve and deny.

```
GET  /v1/organizations/spend_limit_increase_requests
GET  /v1/organizations/spend_limit_increase_requests/{spend_limit_increase_request_id}
POST /v1/organizations/spend_limit_increase_requests/{spend_limit_increase_request_id}/approve
POST /v1/organizations/spend_limit_increase_requests/{spend_limit_increase_request_id}/deny
```

The two `GET` calls read requests, and the two `POST` calls decide a pending one. Priya's tool can show the list, open one request, and offer approve and deny buttons.